An IT administrator has been asked to look over a contract add-on before the legal team starts using it with Claude. He wants a simple inventory: how many named operations it offers, and which of them are named for adding or removing something instead of fetching it.

The add-on is the SpotDraft plugin, and its Claude marketplace listing shows 24 tools. Twenty of them have names that begin with `get_`, such as `get_contract_list`, `get_templates` and `get_legal_intakes`. The remaining four are these:

```
add_contract_comment
create_contract_approvals
create_legal_intake
delete_legal_intake
```

Sorting by prefix gives him his inventory: 20 `get_` tools, one `add_` tool, two `create_` tools and one `delete_` tool. Two of the four exceptions name contracts, one for comments and one for approvals. The other two name legal intake, one to create and one to delete.